Suppose you want Claude to search your company's internal knowledge base, but the Model Context Protocol (MCP) server in front of it sits inside a private network. Claude needs some route to that server before it can run a search. The feature that supplies the route is called an MCP tunnel. Claude Enterprise offers it, and Claude Platform has it as a research preview.